An industry comp sheet, delivered as an Excel model and containing what the listing calls deep operational KPIs (key performance indicators), is one of the outputs offered by the Daloopa plugin in the Claude marketplace. The skill that builds it is `comp-sheet`. Daloopa's listing places it among six financial analysis skills, which it says are powered by Daloopa's institutional-grade data.